**Could I just paste the malformed tool arguments into the `tool_result` as plain text? What does the `INVALID_JSON` object add?**

Plain text is allowed, because the `content` of a Claude `tool_result` block does not have to be JSON. Wrapping the raw string in a JSON object under a single key has two benefits, though:

```json
{
  "INVALID_JSON": "<the unparseable input you received>"
}
```

First, it makes it unambiguous to Claude that your application received invalid JSON. Second, it preserves the original input for debugging. The situation comes up with fine-grained tool streaming, where the API sends input fragments without validating them. Serialize the wrapper to a string, and set `is_error` to `true` on the block. A strict tool call whose block stays open is excluded and is left out of the next request.